**Asking a Postgres database questions in plain language (Claude Agent SDK)**

A developer who wants an answer to "How many users signed up last week? Break it down by day." doesn't have to write the query or describe the tables. An agent built on the Claude Agent SDK can find the schema of a Postgres database on its own, compose the SQL and report what came back. The piece that makes this possible is a Model Context Protocol (MCP) server, an external tool provider, named DBHub and installed from `@bytebase/dbhub`. Because the agent's SQL may include writes, restrict DBHub with `readonly = true`.